`claude_security_finding_deleted` is a Compliance API activity type returned by `GET /v1/compliance/activities`. It records that a user permanently deleted a Claude Security finding. `finding_id` names the deleted finding (for example "find_..."), and `scan_project_id` names the scan project it belonged to (for example "spj_..."). The optional `access_via` field can be null or one of `"member"`, `"organization_admin"`, `"organization_capability"`, `"organization_share"`, `"owner"` or `"unspecified"`.